**Comparing the two components of the MRPeasy plugin for Claude**

The MRPeasy plugin, found in the Claude plugin marketplace, lets a user read, but not change, data in a MRPeasy manufacturing ERP (enterprise resource planning) account. It does so by way of MRPeasy's MCP (Model Context Protocol) server. The plugin includes two components, and its marketplace listing describes them in different terms.

| Component | What the listing says about it |
|---|---|
| Mrpeasy | It connects to app.mrpeasy.com. |
| mrpeasy-data | It is for any question, analysis or report that uses data from a connected MRPeasy account. |

Mrpeasy is defined by its destination, the address app.mrpeasy.com. By contrast, mrpeasy-data is defined by when to use it. Its description begins "Use for any question, analysis or report that uses data from a connected MRPeasy account" and goes on to name topics including customer orders, manufacturing orders, purchase orders, inventory, low stock, shortages, costs, shipments and traceability.

Consider a user who wants a report on shortages. The request concerns data held in a connected account and names one of the listed topics, so it is the kind of work for which mrpeasy-data is meant. A question about costs or about traceability would qualify for the same reason.

What such a report can contain depends on who signed in. Users of the plugin log in with their own MRPeasy account, and the user rights attached to that account in MRPeasy set the limit on what they see.